During code review, a junior developer flags what looks like a mistake. The function only reads a secret and changes nothing, yet it sends a `POST`. She proposes switching it to `GET` to match the other read calls in the codebase.

The method is intentional. The function calls Reveal Tunnel Token in the Claude Admin API, which returns an MCP tunnel's current connection token:

```
POST /v1/organizations/tunnels/{tunnel_id}/reveal_token
```

Anthropic exposes this endpoint as `POST` so that the token does not appear in intermediary access logs. The right outcome of the review is to keep `POST` and add a comment with that reason.

A more useful ticket would cover migration, because the endpoint is deprecated. It will be removed after a migration window, and `/v1/tunnels` on the Claude API supersedes it.